**Event-based hook organization: when to use it**

Event-based organization, one of the hook patterns in the plugin-structure skill (plugin-dev plugin, anthropics/claude-plugins-official), splits a Claude Code plugin's hooks into separate files per event type. The skill recommends it in three situations: the plugin has 10+ hooks, different teams manage different events, or the hook configurations are complex. Because Claude Code lacks support for file references, a build script combines the files into `hooks.json`.